Halving the noise in a pass/fail eval takes roughly four times as many cases when the repeat count stays fixed. A Claude API application tested on 25 cases, each run twice, has a noise floor (the half-width of the paired-difference 95% confidence interval) near ±14 points. Growing the set to 100 cases at the same two reps brings that near ±7. The square-root relationship comes from the pass-rate approximation `1/sqrt(n·R)`, for n cases and R reps.